**Forum answer: "My compile step blocks everything on `claude-mythos-5-2`"**

*Question.* My coding agent calls the Claude Messages API with `claude-mythos-5-2`. It compiles through the bash tool, which takes six minutes, and it finds extra tools through a custom tool search. Can I use async tools, answering both with `status: "running"` and sending the real results later?

*Answer.* Your model is fine. Async tools are supported on `claude-mythos-5`, `claude-mythos-5-1` and `claude-mythos-5-2`, and on `claude-fable-5`, `claude-fable-5-1` and `claude-fable-5-2`. The obstacle is the two tools.

Bash is an Anthropic-schema client tool, like the text editor, memory and computer use tools, and calls to those can't be async. Give the slow command its own custom tool and declare the wait tool, which Claude calls when it has nothing to do or say until a result arrives:

```json
"tools": [
  {
    "name": "compile_project",
    "description": "Compile one target. A run takes minutes.",
    "input_schema": { "type": "object", "properties": { "target": { "type": "string" } }, "required": ["target"] }
  },
  { "type": "wait_20261101", "name": "wait" }
]
```

A `compile_project` call can now take a running result, and nothing in the definition has to mark it as async.

The tool search is a different matter. Its result carries `tool_reference` blocks, and a call with that kind of result can't be async even though the tool is custom. Wait until the search has finished, and then send one final result, a `tool_result` without the running status, whose content is only the `tool_reference` blocks.